How does Anthropic's Business Associate Agreement (BAA) apply when a Claude API organization has zero data retention (ZDR)? The question matters because the Claude Console's self-serve path, where eligible organizations execute the standard BAA and enable HIPAA readiness themselves, isn't offered to organizations under a ZDR arrangement. The document that answers it is the HIPAA Implementation Guide, which Anthropic publishes at https://trust.anthropic.com/resources.